An indie developer runs a recipe-planning app on the Claude API and wants a quick opinion on whether its prompt carries dead weight. She has approved no API spending and doesn't want a long report or rewritten files.

The `prompt-audit` subcommand of the `/claude-api` skill includes billed checks, and it can produce a full report and a diff. Those parts aren't required to get value from it, because its pattern tables can be applied to a prompt read-only.

That lighter use is how `/claude-api latency-optimize` handles her question when the prompt text is the lever:

```
/claude-api latency-optimize can my prompt be shorter or cleaner?
```

It runs the audit read-only, asks nothing, skips the billed checks, and leaves out the full report and diff. The findings are folded briefly into the answer: where the problem is, which pattern it matches and what to do about it. Each edit is described as a proposal.